**My agent workflow touches three things: Claude Managed Agents sessions, file uploads and skills. Are all three still beta?**

Only the first. The Files API and the Skills API on Claude Platform are out of beta, so requests to them need no beta header. Managed Agents endpoints do still require `anthropic-beta`, and for session calls the value is:

```
anthropic-beta: managed-agents-2026-04-01
```

If you are writing raw HTTP, put that header on the session requests and send the Files and Skills requests without a beta value. Those requests still need what every endpoint needs: an API key (in `x-api-key` or as `Authorization: Bearer <key>`) and an `anthropic-version` header such as `2026-10-21`.